To learn where and by how much an IT budget departs from IDC's forecast, a customer can upload the budget to Claude, with the data remaining private to that customer. To narrow down procurement software vendors, a customer can get the three best fits in an Excel scorecard drawn from IDC's MarketScape research and procurement database. Anthropic's article on IDC Research (IDC) offers both scenarios as illustrative uses of IDC Quanta, IDC's technology intelligence platform, in Claude.